The Databricks Genie connector assigns separate tools to asking, receiving and fetching data. A question goes to Databricks Genie through either `view_ask` or `genie_ask`. The response is then obtained with `genie_poll_response`. A further tool, `genie_get_query_result`, returns the full dataset of a query, and the Claude marketplace listing describes that last step as something done only if needed.